**My Claude Code sessions on one machine used to stop messaging each other after twenty or so messages until I typed something. I believe that cap was raised a lot. True?**

True. Claude Code 2.1.323 changed how many messages each of your sessions on the same machine can send the others without a prompt from you. The number went from about 20 to 100,000.

A matching change covers Claude Desktop. A Code tab session there could send 20 messages to your other sessions before waiting for you to type again, and 2.1.323 raised that number to 100,000 as well. A limit still exists in both cases, but it now sits at 100,000 messages.